Do you want faster back-and-forth exchanges with Claude Fable 5, or does a job get finished only after more time than it warranted? Both cases point to the same change: turn down the effort setting. As the primary control over the intelligence, latency and cost trade-off on Claude Fable 5, effort can drop to a lower level such as `medium` or `low`, the levels intended for routine work.